`external_user_details.email_hash` is how an email address reaches a Claude API user profile, since the profile (the record for one end customer) has no field for the address itself. You compute this hash, and likewise `name_hash`, with a function you choose. Anthropic can then see which of your profiles share an email address or a name. Only values computed the same way match, so apply one function to every profile and treat case and whitespace identically each time.